**When Allow and Auto mode are missing in Slack**

If the Claude Tag prompt offers no **Allow** choice and the Claude app's **Home** tab in Slack shows no **Auto mode**, an Enterprise admin may have made review mandatory. Claude then holds all results from members' personal connectors (their own claude.ai tools) until the requester reviews them, whether or not the sensitive-content check flagged them. Team plan organizations have no such control, so members there decide for themselves, as do Enterprise members while it's off. The switch is **Require human review of every message that uses personal connectors**.